**Comparison: Spec Changes in MCP 2026-07-28 and Related Features in Claude**

Anthropic's July 28, 2026 announcement covered both changes to the Model Context Protocol (MCP) specification and features available in Claude. Two pairs of these deal with similar topics and are easy to confuse.

| Topic | In the MCP 2026-07-28 spec | In Claude |
|---|---|---|
| Interactive UI | Versioned extensions framework | MCP Apps support |
| Identity | Auth hardening | Enterprise-managed auth |

**Interactive UI.** At the protocol level, MCP 2026-07-28 places MCP Apps and Tasks under a versioned extensions framework. Developers gain a formal route to add capabilities like interactive UIs and long-running work, and the core protocol does not have to change. In Claude, MCP Apps are what the user encounters: a server draws interactive UI right in the conversation, so the person can see what a connector is doing and work with it inline without moving to another tab.

**Identity.** The spec's auth hardening brings authorization into line with production OAuth 2.0 and OIDC deployments, which lets MCP servers connect to enterprise identity systems such as Entra or Okta without workarounds. Enterprise-managed auth is a Claude feature for admins, who use their identity provider (IdP) to provision MCP connectors for the entire organization. After an admin authorizes a connector one time, access passes to users through their existing IdP groups. The connector is connected at first login, and the end user performs no setup.